"Claude with Google Cloud's Vertex AI" is a course on Claude Academy. It is organized into nine modules, in this order: Accessing Claude with the API, Prompt evaluation, Prompt engineering techniques, Tool use with Claude, Retrieval Augmented Generation, Features of Claude, Model Context Protocol, Agents and workflows, and a Final assessment. The first eight modules teach topics through lessons, while the Final assessment module consists of a quiz.